`anthropic.types.beta.BetaBase64PDFBlockParam` was removed in version 1.x of the `anthropic` Python SDK, so code that still imports it breaks after an upgrade from 0.x. Its replacement, `anthropic.types.beta.BetaRequestDocumentBlockParam`, is an identical type. The fix is a pure rename applied to the import and to every reference.

```python
# 0.x
from anthropic.types.beta import BetaBase64PDFBlockParam

# 1.x
from anthropic.types.beta import BetaRequestDocumentBlockParam
```